**Smallest Python setup for Claude Managed Agents on Amazon Bedrock? Code plus env vars.**

```python
from anthropic import AnthropicBedrock

client = AnthropicBedrock()
```

The constructor takes no arguments here because the client locates credentials through the default AWS credential chain. Before you run it, prepare the environment in three ways:

- Supply an IAM role's credentials, which sign the requests.
- Set `AWS_REGION` to a region where Claude Managed Agents is available.
- Unset `AWS_BEARER_TOKEN_BEDROCK`, so that the client signs requests with your AWS credentials.

Claude Managed Agents is in beta on Amazon Bedrock. The client comes with the latest version of the Python SDK, so upgrade if you have an older install.